**Running a repeat Claude Code job without hosting anything**

Describing a job once and having it run on Anthropic's infrastructure removes the usual upkeep: no computer of yours has to stay awake through the night, and there is no script, server or workflow file to look after. Claude Code does this by bundling your prompt with a repository and any required connectors, then running the bundle whenever a trigger fires. The feature is the cloud scheduled task, which used to be named a routine. Before depending on it for something important, keep in mind that it is in research preview and that both limits and behavior can shift.